# Where can this token go? A routing reference

Services that use Resumable Messages (beta) on the Claude API often hold tokens from more than one endpoint. A token continues a turn that stopped before Claude finished, and its origin decides where it should be sent.

| What you hold | Send it to | What to avoid |
| --- | --- | --- |
| Token from a pause in a Message Batch | A new batch | `/v1/messages`, where the request might fail with `resumption_token_unusable` |
| Token from a pause on `/v1/messages` | `/v1/messages` | A batch, with the same possible error |
| Token for a turn that sets `fallbacks` or `speed` | The endpoint where it paused | A batch, which such a turn can't move to |
| `available_on_other_model` token from a refusal on `/v1/messages` | `/v1/messages` | A batch, which doesn't accept it |
| A refusal inside a batch | No token exists to send | Treating it as a pause |

The first two rows follow one rule: resume on the endpoint where the turn paused. A cross-endpoint move isn't certain to fail, but it might, so store the originating endpoint next to each token.

In C# and Go, the fields in the third row are spelled `Fallbacks` and `Speed`.

The `available_on_other_model` token is for retrying a refused turn on another model. A refusal on `/v1/messages` can return one, while a refused batch request gets no resumption token.

The token counting endpoint is a side trip that leaves the token intact. It accepts `resumption`, includes the paused turn's incomplete block in its count, and keeps the token usable for the real resuming request.